**What is Checkmarx? I saw the name in the Claude Marketplace and have no idea what it does.**

Checkmarx is an application security platform. Security and development teams use it to find vulnerabilities in their code, decide which ones matter most, and fix them before the code ships. Its Claude Marketplace listing carries the label "AI-native Application Security" and describes the product as powered by Claude. The listing sums up the purpose as helping teams find, prioritize, and fix vulnerabilities faster, using Claude-powered agents built for security and engineering teams.